Crypto activity can be spread over exchange accounts, wallets and blockchains, and preparing taxes means turning those records into a report an accountant can work with. One service that says it does this is Summ. On the Claude marketplace, its listing states that it produces accountant-ready crypto tax reports from transaction history drawn from exchanges, wallets and blockchains.